Every call that a city parking-permit service makes to Claude leaves through the same two gateway servers, which have permanent public addresses the team owns. The backend lead wants Anthropic's side to turn away calls from anywhere else.

IP allowlisting for the Claude API does this. It is a beta feature, and it is worth considering when an organization's requests come from fixed public IP addresses under its control, as they do here. After the allowlist is switched on, covered endpoints reject any request from an unlisted address. The covered set includes the Claude Managed Agents (beta) endpoints for agents, sessions, and vaults.

The team should check two things first. For Managed Agents, IP allowlisting works only on the first-party Claude API. The list also applies to the entire organization, so an organization admin must add every needed address before saving it.